**Form mode elicitation and sensitive information**

Form mode is the Model Context Protocol (MCP) elicitation mode in which the client collects structured data from the user on a server's behalf. In protocol version `2026-07-28`, servers must not use it to request sensitive information such as passwords, API keys, access tokens, or payment credentials. Those interactions belong in URL mode, where the server provides a URL for the user to open. URL mode keeps the data out of band, so it never passes through the client or the LLM context.